**I'm about to open my first pull request on anthropics/k12-teacher-skills. How am I supposed to behave there?**

Five behaviors are expected of you under the Code of Conduct of anthropics/k12-teacher-skills, Anthropic's repository of agent skills for K-12 teachers. Use welcoming and inclusive language. Respect differing viewpoints and experiences. Accept constructive criticism gracefully. Focus on what is best for the community and the project. Show empathy toward other community members. For a first pull request, the third point will probably come up soonest, since a reviewer's constructive feedback is something the Code of Conduct asks you to accept gracefully.